# Troubleshooting: setting up a Claude Code cloud scheduled task

These entries cover the **New scheduled task** dialog for cloud scheduled tasks, formerly routines, a Claude Code feature in research preview.

**The task turned out to be a claude.ai chat task.**
Look at the **Repository** row when creating the task. If it reads **Picking a repository makes this a Claude Code task**, a repository is what makes the task run Claude Code in a cloud session. Leaving it empty and adding nothing but a schedule trigger produces a scheduled task for claude.ai chat. Select a repository to get the Claude Code kind.

**The token for the API trigger is gone.**
An API trigger starts the task on an HTTP POST to its endpoint with a bearer token. The **API token** dialog, which appears after you click **Create**, displays that token a single time. If the dialog was closed first, generate a new token, and copy it right away.

**A run cannot reach an internal service or a particular domain.**
The **Default** cloud environment uses **Limited** network access with **Allow package managers** checked. Its runs reach the default allowlist, which covers package registries, cloud provider APIs, container registries, and common development domains. For your own services or any domain off that list, edit the environment's network access before running, or create a separate environment first and select it for the task.

**No effort level can be selected.**
The model selector in the prompt input sets the model for every run. For a Claude Code task, **Effort** in that selector shows the current level and lets you switch, provided the chosen model offers effort levels. The selector's **Default** option has none, so pick a model that offers them.